**I assumed PR filters on Claude Code scheduled tasks were exact-match only. Can I do prefixes, or exclude certain values?**

Both are possible. On the GitHub trigger of a Claude Code cloud scheduled task (formerly a routine, in research preview), every pull request filter pairs a field, such as Title or Head branch, with an operator. There are six operators: equals, contains, starts with, is one of, is not one of, and matches regex.

For a prefix, use starts with. To exclude values, use is not one of, and to accept any value from a set, use is one of. Be careful with matches regex: it tests the entire field value, so use contains when you only want a literal substring.